Which dependency does a Java build need for Claude Models on Google Cloud (Anthropic managed)? The base Anthropic Java SDK, `anthropic-java`, is one half of the answer. The other half is a cloud artifact declared beside it at the same version. It is not `anthropic-java-vertex`, which is its own artifact and follows the same installation rule. The correct choice for the Anthropic managed offering is the beta artifact `anthropic-java-google-cloud`.